**Handover memo: how our dependency-update agent handles secrets on Claude Managed Agents**

You are inheriting an agent that opens upgrade branches, files tickets through an MCP server and queries our package registry. Here is where each secret lives.

The credential store is called a vault. It was once known internally at Anthropic as TATs, for Tool/Tenant Access Tokens.

In our cloud environment, no secret is placed in the sandbox. Each is attached after the request leaves, by one of three mechanisms:

- The ticket server's MCP calls pass through an Anthropic-side proxy, which takes the credential from the vault and adds it.
- `git pull`, `git push` and GitHub REST calls on the attached repository pass through a git proxy, which supplies the `github_repository` resource's `authorization_token`.
- The registry key is an `environment_variable` credential. The sandbox holds a placeholder that is exchanged for the key at egress, and only for the credential's allowed hosts.

Our self-hosted environment differs on the last item, because `environment_variable` credentials are not supported there yet. We registered a custom tool instead, meaning that our application runs the call. The orchestrator keeps the registry key, watches for an allowed `agent.custom_tool_use` event, performs the lookup and replies with `user.custom_tool_result`. The exchange uses the authenticated event stream we already have, so nothing is exposed publicly and the sandbox never sees the key. Use the same pattern for any other secret that a vault cannot carry.

Please refuse one shortcut in review: writing an API key into the system prompt or a user message. The key would persist in the session's event history.